# Porting a streaming app between clouds: what changes for structured outputs

Teams that move a Claude application from one provider to another often ask whether structured outputs will still be there and whether the stream will look the same.

## Will the feature be available?

Structured outputs, which cover JSON outputs (`output_config.format`) and strict tool use (`strict: true`), are offered on seven platforms. Three are tied to Amazon: Amazon Bedrock, Amazon Bedrock (bedrock-runtime), and Claude Platform on AWS. Two are on Google: Claude Models on Google Cloud (Anthropic managed) and Claude Models on Google Cloud (Google managed). The other two are Microsoft Foundry and the Claude API itself.

## What can look different?

Long string values in JSON outputs are the thing to test. The usual pattern is that the first 200 bytes are sent and the rest then follows word by word. On Amazon Bedrock and on Claude Models on Google Cloud (Google managed), a long string of any kind can be delivered in one go. An interface that shows a typing effect for a long field may display the full text at once after a move to either platform.

## What should the client handle regardless?

- **Granularity.** JSON outputs progress one key and value at a time. Strict tool inputs may show up parameter by parameter, or all together when the call ends. Piece sizes might change, so the client should not depend on them.
- **Silence.** The API fills a long pause with `ping` events that can be 30 seconds apart. Idle timeouts in the new environment need to be longer than 30 seconds.
- **Completion.** The `message_delta` event carries the stop reason, and the client should check it before using the output.